Anthropic's guidance "Preparing your security program for AI-accelerated offense" recommends tying access to verified hardware rather than credentials. Production systems and sensitive internal tools should be reachable only from managed employee devices that have attested hardware identity. That device check is paired with phishing-resistant two-factor authentication (2FA), meaning FIDO2 or passkeys. The guidance says, "Stolen credentials alone should never be sufficient to gain access." It extends the rule to calls between production services, which should also be rooted in hardware identity.